**Q: As an iOS dev I figured Respiro was native Swift from day one. Was it?**

It wasn't. The initial MVP (minimum viable product) of Respiro, Kostiantyn Vlasenko's stress management app, was based on React Native. That version became problematic because Vlasenko lacked an Android phone to test on. He then used Claude Code to rewrite the app in Swift, from scratch, and the rewrite took a few hours, according to Anthropic's May 1, 2026 profile of him. Vlasenko was a project manager with no programming experience when he started the project, which he decided to build in February 2026 for the Built With Opus 4.6 Claude Code Hackathon.